**Isn't a plugin just a skill with a different name? And don't I need the terminal to install one?**

A coworker told me plugins are a CLI thing, and I only use the Claude Desktop app.

**Answer:** Neither point is right. A Claude Code plugin is a reusable package, and skills are only one of the things it can add. Plugins add skills, agents, hooks, MCP servers, and LSP configurations to Claude Code.

The terminal isn't required either, because you can install plugins from the Claude Desktop app. In the Code tab, the plugin browser opens from the **+** button next to the prompt box in a local or SSH session. Note that plugins aren't available in WSL sessions.